**Briefing: the shared company profile in claude-for-legal**

The legal plugins in Anthropic's anthropics/claude-for-legal repository share one file that describes the user's company:

```
~/.claude/plugins/config/claude-for-legal/company-profile.md
```

This briefing covers how the `cold-start-interview` setup skill of the `employment-legal` plugin uses that file. The plugin, according to the skill's preamble, serves people who handle hiring, terminations, investigations, leave, policies, worker classification and international expansion. Users whose work lies elsewhere are directed to `/legal-builder-hub:related-skills-surfacer`.

**When the profile exists.** Claude is told to read it and show a one-line confirmation: "You're [name], [practice setting], at [company], [industry], operating in [jurisdictions]. Right? (Or say 'update' to change the shared profile.)" Once the user confirms, the company questions are skipped and the interview moves to the plugin-specific ones.

**When the profile is absent.** The skill asks the company questions and writes the answers to the shared file, following the template at `references/company-profile-template.md` in the plugin root. The user is then told: "I've saved your company profile — the other legal plugins will read it and skip these questions."

**What is shared.** Nine items belong in the profile: practice setting, company name, industry, what the company sells, size, jurisdictions, regulators, risk appetite and escalation names. The skill says these should not be asked again if the profile exists.

**What stays with each plugin.** Questions specific to one plugin remain per-plugin. The skill's examples are playbook positions, review framework, house style and supervision model.